Offshore sailors chat with a passage planner while a weather-routing job runs. The developer cancels and restarts the job whenever the conversation gets summarized, assuming that the old call can no longer be answered.

The restart is unnecessary. With async tools on the Claude Messages API, a call is still running at a `compaction` block if its latest result before the block has `status: "running"`. Keep the messages before the block, and the call accepts its later results as usual, with or without a summary in the block. Send the routing outcome as another `tool_result` for the same call. Dropping those messages makes that request return a 400 error.

For budgeting, token counting follows the same rules as a Messages request. The count includes any call that Claude still receives after a compaction summary, the text that the API adds to results, and the wait tool.